`domain_already_exists` and its counterpart `credential_already_exists` are Claude Tag API error codes that can answer a question left by an earlier `503`. A `503` on a request that adds a domain entry or a credential to a Claude Tag Bundle doesn't reveal whether the entry was saved. Resend the same request: if the first attempt was stored, the resend returns the matching code. The Claude Tag API is in beta and available to Claude Enterprise organizations only.